**How to get the Product Legal plugin running and keep it current**

These steps cover the Product Legal plugin from the Claude marketplace, from first install through daily use.

1. **Run cold-start-interview.** This skill is meant for a fresh install or for onboarding product counsel. It connects to your launch tracker, reads past reviews and learns your risk calibration, the standard that the plugin later applies when it weighs questions and launches.

2. **Let launch-watcher monitor the tracker.** It runs daily against the launch tracker, which can be Jira or Linear, and looks for upcoming launches that likely need legal review. The aim is to flag them before product counsel gets surprised. You can also trigger it yourself by asking "what launches are coming".

3. **Send short questions to is-this-a-problem.** For the kind of quick question that arrives over Slack, this skill gives a fast answer by pattern-matching against your calibration. Phrases such as "is this a problem", "quick question" and "can we do X" bring it into play.

4. **Use customize for single changes.** When one part of your product counsel practice profile needs updating, you do not have to repeat step 1. The customize skill guides you through changing one thing, for example your escalation contacts or the risk calibration itself, and spares you a full re-run of the cold-start interview.